**Q: I came across something called Clarity AI in the Claude marketplace. What does it actually do?**

Clarity AI is a plugin listed in the Claude marketplace, and its tagline is "Simulate fund classifications under proposed SFDR 2.0." SFDR 2.0 is a framework proposed by the European Commission under which investment funds would be classified. The plugin lets you assess, directly from Claude, how a given investment fund may be classified under that proposed framework. The word "may" matters here, because SFDR 2.0 is a proposal and the plugin's output is a simulated classification. The marketplace listing has an "Add to Claude" link for the plugin.